Financial conditions are assessed on the LSEG Financial Analytics Plugin's macro and rates dashboard through swap spreads, defined as the swap rate less the government yield at the same tenor. Three tenors are priced: 2Y, 5Y and 10Y. The fifth step of the plugin's `/macro-rates` command directs Claude to obtain these swap rates by making a list call, followed by a price call, to the tool `ir_swap`.